`none of the settings the server returned could be applied as written` is a cause Claude Code can report when a session hasn't started because the organization's settings have to load first. The remedy has two steps in order: ask the administrator to correct the organization's server-managed settings, and then retry starting the Claude Code session.